**Shorter answers in a multi-turn product**

In a user-facing product with multi-turn conversations, a developer may want brief replies, short caveats, and summaries unless the user asks for depth. Three sentences of prompt text express those goals:

```text
Keep responses focused, brief, and concise. Keep disclaimers and caveats short, and spend most of the response on the main answer. When asked to explain something, give a high-level summary unless an in-depth explanation is specifically requested.
```

A brief conciseness instruction of this kind works well on Claude Opus 5, a model that answers at greater length by default than earlier Opus models did.